Streaming and batch processing are both compatible with the tool search tool, the Claude API feature through which Claude finds tools in a catalog and loads them as needed. With streaming enabled, tool search events are delivered as part of the stream. For batch work, the tool can be included in requests sent through the Message Batches API.